**OneNote and the Microsoft 365 connector**

The Microsoft 365 connector in Claude Desktop (Claude for Government) does not open OneNote content. Claude can find a OneNote file, but it cannot open OneNote notebooks or read their pages. The workaround is on the member's side: export the pages from OneNote as a PDF, then save the PDF to OneDrive or SharePoint, where Claude can read it through the connector.